**Deployed, Piloted or Explored: A Guide to AIG's Claude Projects**

Anthropic's case study of the insurer AIG covers several projects at different stages. Anyone citing one of them should match the statement to its stage.

**If the subject is underwriting, the tool was in use.** Underwriting by AIG Assist was deployed in AIG's Lexington Middle Market Property business, among the company's largest businesses in North America. There, as of March 31, 2026, it let underwriters review over 30% more submissions (requests for coverage) and quote them 55% faster.

**If the subject is claims, the results come from early pilots.** AIG brought Claude to its claims organization through Claims by AIG Assist. In those pilots, the time to respond to clients after a claim is filed dropped from days to hours, and coverage reviews went from hours to minutes.

**If the subject is software engineering, AIG was exploring it.** The company was looking at giving its software engineers access to Claude Code. Claude Enterprise would be the route of deployment, alongside the governance controls a regulated insurer requires.

**If the subject is agent teams, AIG was also exploring these.** The idea was for teams of purpose-built agents, built and deployed with Anthropic's help, to amplify what underwriting teams can do. One scenario under consideration divided the work four ways:

1. An agent takes in submissions and extracts data.
2. A second checks risk against underwriting guidelines.
3. A third benchmarks pricing against portfolio targets.
4. A collaboration agent pulls their work together.

Underwriters would oversee every decision in that scenario.